Rafael administers Zoom for a chain of bicycle shops. A developer setting up Zoom Virtual Agent has messaged him for the app credentials and the campaign details, and he has been clicking through menus without finding both in one place.

They are kept in separate places, according to the environment-variables reference in the virtual-agent skill of the partner-built Zoom plugin for Claude:

1. Zoom Marketplace app credentials come from the OAuth app in Marketplace.
2. Virtual Agent campaign and entry settings are in the AI Management area of the Zoom admin portal.

Rafael therefore makes two stops. He opens the OAuth app in Marketplace for the credentials, then goes to AI Management in the admin portal for the campaign and entry settings. If the developer also asks for the knowledge base ID, `ZVA_KB_ID`, it is in the Knowledge Base settings in AI Management.